A legal operations manager is about to forward an evidence spreadsheet to a business colleague who asked how the lawsuit is going. The top row should give her pause. The /claim-chart skill in the litigation-legal plugin of Anthropic's claude-for-legal repository tells Claude to place the work-product header in the spreadsheet's first row, with this notice alongside it:

> This chart is derived from source documents that may be privileged, confidential, or both. It inherits the sources' privilege and confidentiality status — distribution beyond the privilege circle can waive privilege. Store with the matter's privileged files and make distribution decisions deliberately. Nothing in this chart has been filed or served; it is a draft for attorney review.

Following the notice means keeping the file with the matter's privileged files and deciding deliberately who receives it.